**Our Java service is fully non-blocking, and writing `.async()` before every Claude call is getting old. Is there a client that's asynchronous from the start?**

There is. The Anthropic Java SDK includes `AnthropicClientAsync`, which you create with `AnthropicOkHttpClientAsync`:

```java
import com.anthropic.client.AnthropicClientAsync;
import com.anthropic.client.okhttp.AnthropicOkHttpClientAsync;
import com.anthropic.models.messages.Message;
import com.anthropic.models.messages.MessageCreateParams;
import com.anthropic.models.messages.Model;
import java.util.concurrent.CompletableFuture;

AnthropicClientAsync client = AnthropicOkHttpClientAsync.fromEnv();

MessageCreateParams params = MessageCreateParams.builder()
    .maxTokens(1024L)
    .addUserMessage("Hello, Claude")
    .model(Model.CLAUDE_OPUS_5_6)
    .build();

CompletableFuture<Message> message = client.messages().create(params);
```

It supports the same options as the synchronous `AnthropicClient`. What changes is the return types: most methods give you a `CompletableFuture`, so `messages().create(params)` yields `CompletableFuture<Message>` with no `async()` call in between.